The Research Desk workshop for Claude Managed Agents is build-it-yourself. On `main`, five parts are left as numbered `TODO(workshop-N)` stubs: the chat round-trip (send a message, stream the reply), the agent definitions, the memory mount, the outcome kickoff and the dispatch handler. The guided walkthrough, `WORKSHOP.md`, is divided into acts that take the participant through filling them in. Finished versions of the stubbed files are kept in `solutions/`.